Teams that want to watch Claude Code usage and costs per user and per model during a Google Cloud rollout do not have to build a dashboard themselves. One prebuilt view combines adoption, coding activity, token usage and estimated spend, all drawn from the OpenTelemetry metrics that Claude Code exports. Its name is the Claude Code Monitoring template, and a copy is available straight from the Google Cloud Monitoring console.